Twelve hours is the longest a credential may live when the customer's own system issues it under Red Team Access or Specialized Access in Anthropic's Cyber Verification Program. Before issuance, a person has to pass phishing-resistant multi-factor authentication and a service has to present a verified workload identity. Nothing static may be left behind on endpoints, in source code, or in shared stores. Any key or secret that can mint model credentials has to be held in a secrets manager or key management service that logs access. The requirement's name is Customer-Operated Credential Systems.